**Q: My CITE-seq data is already an `.h5mu` file. I think I can just read it with mudata and pull out the two modalities for the totalVI workflow, right?**

Right. An `.h5mu` file is MuData format, and it loads with `md.read_h5mu()`, where `md` is the `mudata` package. The totalVI reference in the scvi-tools skill of Anthropic's Bio-Research plugin reads the file and then copies the RNA and surface protein modalities from `mdata['rna']` and `mdata['protein']`:

```python
import mudata as md

mdata = md.read_h5mu("cite_seq.h5mu")

adata_rna = mdata['rna'].copy()
adata_protein = mdata['protein'].copy()
```

The next step in that reference combines the two objects into a single AnnData object, with the protein matrix placed in `obsm`, which is where totalVI expects protein data.